`startVideo()`, `stopVideo()` and `switchCamera(deviceId)` are the Zoom Video SDK for Web methods that control the user's own camera. All three are called with `await` on `stream`, the media stream returned by `client.getMediaStream()` once `join()` has completed. The first turns the camera on, the second turns it off, and the third changes to the camera identified by `deviceId`.

```javascript
// Start/stop own camera
await stream.startVideo();
await stream.stopVideo();

// Switch camera
await stream.switchCamera(deviceId);
```